**If Claude in Outlook has learned how I write on my desktop, is that saved in the cloud somewhere?**

It isn't. The Claude for Outlook writing style guide, draft preferences, and scratchpad are stored on the device, are not synced between devices, and are not backed up on any server. You can delete them with "Delete what Claude has learned about my writing" under "Writing style" in settings. That deletion has exceptions: for example, it leaves memory notes and saved conversations, and it cannot remove anything already sent to the model endpoint. Note that "not backed up" is different from "never sent". Every message you send to Claude in Outlook includes the scratchpad.